Four sample tasks illustrate one banking plugin in the Claude marketplace: drafting a Confidential Information Memorandum (CIM), generating a one-page company profile for a pitch book, running an accretion/dilution analysis, and building a universe of buyers. The listing labels these example uses CIM Builder, Strip Profile, Merger Model, and Buyer List respectively. All four belong to the plugin named Investment Banking.